Priya was promoted from staff engineer to manager two months ago and faces her first review cycle. She knows there should be a part each engineer writes about themselves, a part she fills in, and some preparation for the meeting where managers compare their reviews, but she has no structure for any of it.

The `/performance-review` skill gives her that structure. It ships with the Human Resources plugin for Claude Cowork and lays out a performance review with a self-assessment, a manager template and calibration prep. The skill is already set up to gather a report's work for the period and draft the review against the manager's framework. Priya adds the plugin (it may not be available yet if an admin manages plugins), puts her career framework and team roster in a working folder, points Cowork at it, and runs `/performance-review`.